The `strict: true` setting keeps input checking active on Claude Opus 5.6 and Claude Sonnet 5.6 even when the same Claude API tool has eager input streaming enabled. Consider a tool definition that includes both fields:

```json
"strict": true,
"eager_input_streaming": true
```

Eager input streaming ordinarily sends unvalidated fragments as they are generated. With this pair on these two models, the input is still checked, and it can reach the client all at once at the end instead of in fragments.